The Claude Marketplace listing for Harvey, a legal AI platform powered by Claude, ends with legal terms. Purchasing, deploying, accessing, or using the product means agreeing to comply with the provider's terms of service and with any applicable open source software licenses bundled with it. The listing also states that providers are responsible for their product descriptions and product content, and that Anthropic does not warrant provider content is accurate, complete, or error-free.